Claude-made home screen widgets in Claude for Android, a beta on the Pro, Max, and Ultra plans, usually return by themselves after a sign-out if you sign back in to the same account within 30 days. They come back without the counts, lists, or other things you entered. Otherwise, restoring them is manual: open each widget in Artifacts, tap "Allow" if it asks, and choose it again on your home screen.